**Neither setting wins outright**

Sometimes the lower Claude API effort setting solves most of a sample while several tasks pass only at the higher one. The next step is to list those tasks by name, because they indicate where extra effort could be applied selectively: by retrying failed attempts at higher effort (given tests, a checker or a validator to detect failure), or by raising effort on particular user turns with per-message effort. A sweep result of this shape is a mixed curve.